When a person speaks a question into Claude for iOS or Claude for Android, sees it appear on its own as written text in the chat window, and then reads a written answer from Claude, the feature at work is dictation. Its job is turning speech into a written prompt, and the reply to a dictated prompt comes back as text rather than audio.